When 20 or 30 people share one task board with agents, the right person has to be brought in at the right moment. Notion treats that as part of the same job as automating the workflow: in its thinking, working out the automation also means working out permissions and collaboration. That account comes from Notion product manager Eric Liu, speaking to Anthropic about the agents Notion ships on Claude Managed Agents.